A data engineer inherited a module with no tests, and the few she has drafted check only the case where everything goes right. She wants a method for a helper that writes more thorough ones. The `code-quality` example plugin, in the plugin-structure skill of the plugin-dev plugin for Claude Code (repository anthropics/claude-plugins-official), defines a sample agent for this in `agents/test-generator.md`. Its process has five steps: analyze the code's purpose and logic, map all execution paths, design inputs covering all paths, design assertions that define expected outputs, and write the tests in the project's framework. The file also sets what generated tests are to include: happy path scenarios, edge cases and boundary conditions, error handling verification, mock data for external dependencies and clear test descriptions. Because inputs must cover every mapped path, the method addresses her gap. She can reuse both lists in her agent.